**Where is the connectors menu in Claude?**

*Where do I click to see connectors without leaving Claude?*

You have two routes to connectors, the links that let Claude work with your other tools. The first starts in the left sidebar: open Customize > Connectors. The second starts in a chat: click the + button in the lower left of the chat window, then select Connectors.

Either one lets you browse connectors from inside Claude. The + > Connectors path is available in any chat, so you can find a connector in the middle of a conversation. Customize > Connectors is also the place where you can disconnect a service later.